Receiving `{}` where product attributes were expected is a sign to revise the schema. The choice of repair turns on one question: do you know the keys? If every product has, say, a color and a size, write those keys into the object's definition. If the keys can't be predicted, change the field to an array. This guidance applies to Claude structured outputs on supported models such as `claude-sonnet-5-6`, where the case is known as an object with arbitrary keys.